A "python: command not found" error during the Text-to-SQL with Claude evaluation in Anthropic's claude-cookbooks repository is what appears when a python binary is not present. It traces back to a default of promptfoo, the tool running the evaluation, which calls `python` in the user's shell. For that default to work as intended, the name `python` has to point to the appropriate executable.